**Q: Writing tests for our async tool handler (Claude Messages API, `claude-opus-5-6`). Is it safe to assert that the response after a `"running"` result contains a `wait` call?**

That assertion would fail on valid responses. The `wait` tool is what Claude calls when it has nothing else to do or say until a result arrives, and that is one of three outcomes. If Claude has other work, it calls other tools instead of `wait`, and you answer them as usual. If it has something to tell the user, it can say it and end its turn without calling any tool. Cover all three branches in your handler, and check in each one that the slow tool's final `tool_result` still gets sent once the job completes.